**Q: Where does AI text generation tend to break down?**

In two places, which Claude Academy's AI Capabilities and Limitations course groups together as the limitation zone of Next Token Prediction. That term describes how generative AI writes word by word according to what tends to follow what. The first place is novel or sparse territory, as opposed to the patterns that the model has seen many times. The second is any task that requires telling "true" apart from "sounds true." The generative process that makes the model fluent also makes it fabricate, so a well-written passage can still be wrong when the task depends on that distinction.